The stub `curl` in the claude-agent-sdk-python verify skill's test harness logs its arguments, writes `CURL_BODY` (or a default script) to the file named by `-o`, and exits with `CURL_EXIT`, which defaults to 0:

```bash
#!/bin/bash
out=""; prev=""; for a in "$@"; do [ "$prev" = "-o" ] && out="$a"; prev="$a"; done
echo "[stub curl] argv: $*" >> "$MARKER"
[ -n "$out" ] && printf '%b' "${CURL_BODY:-#!/bin/bash\necho hi\n}" > "$out"
exit ${CURL_EXIT:-0}
```

Its companion stub `bash` only records its arguments. Both log to the `$MARKER` file, because `run_command()` captures the child's output and swallows anything printed to stderr.